**Instrument data for Excel users and systems without JSON**

Someone who works in Excel, wants a quick analysis, or loads data into a system that lacks JSON support is best served by a plain 2D table. In such a table every measurement occupies its own row, with the metadata repeated. This is the flattened CSV format of the `instrument-data-to-allotrope` skill from Anthropic's anthropics/knowledge-work-plugins repository. It does not have to replace the structured format, since the skill can produce the CSV and Allotrope Simple Model (ASM) JSON together.